**Q: I wanted Claude to tidy up some old session history files under `~/.claude/projects/`. In auto mode, Claude Code could read them but not edit them. Would a shell command work instead?**

It wouldn't. Those `.jsonl` history files are Claude Code session transcripts, and auto mode's classifier model blocks writing to them by default, whether Claude writes directly or goes through a shell command. The rule applies under `~/.claude/projects/` and under your configured config directory if you use one. It also covers the metadata lines that Claude Code appends to each transcript entry for its own checks.

What you saw with reads is expected, since reading a transcript isn't blocked.